**Q: Doesn't the final combining request just recreate my original problem? Claude still has to weigh every option against every other one.**

It has a different job from the original all-in-one prompt. In a parallelization workflow, specialized Claude requests run simultaneously and each evaluates one option in detail. The aggregator, which is the final request that receives those analyses, does not need to compare the options from scratch. Claude can focus on evaluating the analysis results you have already gathered and identifying the most promising option from them. In a material recommendation app, the detailed evaluations of metal, polymer, ceramic, and the other materials already exist by that point, so the aggregator works from those evaluations.